A candle maker restocking jars learns that her order is too small for the supplier to ship. Buying more than she planned feels like the only way out.

It is one of three. The inventory-planner skill in Anthropic's small-business plugin includes a sample message for an order below a vendor minimum, written around filters from a vendor named Ferguson:

```
Ferguson's minimum is USD 1,000. The order as sized comes to USD 888.
Clearing the minimum means one more case — 40 filters, USD 148, about 10 extra
days of stock at the 4.1/day rate.
Order the extra case, hold the order until the next item comes due, or
split it across two vendors?
```

The owner can buy the extra case, wait until another item needs reordering, or divide the order between two vendors. The skill leaves that choice with the owner instead of quietly padding the order.